# Decision guide: which early Anthropic Python SDK version supports your client configuration?

A team that maintains an older installation of the Anthropic Python SDK (anthropic-sdk-python) can use this table to see when each way of configuring the client was introduced. Several rows involve `httpx`, a Python HTTP library whose objects the client learned to accept during 2023.

| You need | Introduced in | Released |
|---|---|---|
| Close handlers on the client | 0.3.7 | 2023-07-29 |
| Constants on client instances | 0.3.8 | 2023-08-01 |
| A default timeout for a client | 0.3.10 | 2023-08-16 |
| To pass in your own httpx client | 0.3.14 | 2023-10-11 |
| A root error type exported from the package | 0.3.14 | 2023-10-11 |
| The client's logging setup | 0.4.0 | 2023-10-13 |
| An `httpx.URL` instance as `base_url` | 0.5.0 | 2023-10-18 |
| An `httpx.Timeout` in a method's timeout argument | 0.6.0 | 2023-11-08 |
| The base URL read from an environment variable | 0.7.0 | 2023-11-15 |

Two pairs of rows are easy to confuse. The timeout rows differ in scope: 0.3.10 allowed a default for the client as a whole, while 0.6.0 concerned the timeout argument of an individual method. The base URL rows differ in where the value comes from: 0.5.0 widened what code can pass to `base_url`, while 0.7.0 let the client read the address from the environment.

To decide, mark every row the project depends on and take the highest version among them. A service that supplies its own httpx client and wants the logging setup needs at least 0.4.0. If it also sets the base URL through the environment, the floor rises to 0.7.0.